**I hit Create on our GitHub plugin marketplace in claude.ai and Last synced just says "Syncing..." Did it break? A colleague got an error about an app not being installed instead.**

Yours is behaving normally. After **Create**, claude.ai opens the page for the marketplace (your synced plugin repository), and **Last synced** reads **Syncing...** for as long as the first sync is running.

Your colleague hit a real problem. A dialog message beginning **The Claude GitHub App is not installed on**, naming the repository, means access is missing for the app that organization sync uses to read github.com. Have them go to GitHub, give the Claude GitHub App access to that repository, and try again.